**The `source` object in Files API references**

`source` is the object that holds a Files API reference in two Claude Messages API content blocks, `document` and `image`. Both write it as `"source": {"type": "file", "file_id": ...}`. The third block that takes uploaded files, `container_upload`, sends a file to the code execution tool and omits `source` entirely, so its `file_id` sits directly beside `type`.

```json
{"type": "document", "source": {"type": "file", "file_id": "file_011CNha8iCJcU1wXNR6q4V8w"}}
```

```json
{"type": "container_upload", "file_id": "file_011CNha8iCJcU1wXNR6q4V8w"}
```